The founder of a meal-kit support bot on the Claude API set a ceiling on what each conversation may cost. Her developer has been rejecting any single speed-up that adds cost, and he just discarded a setup that came in a sliver over the ceiling.

A measured latency search, which weighs many changes on an eval, reads the ceiling differently on both counts. The cost limit per task is applied to whole configurations, so the figure to compare is the cost per task of the complete setup. And a cost per task within the noise of the limit counts as within it, so the discarded setup qualifies if its overshoot is inside the noise.

The search's other cost line, "no more than today's cost", is read the same way: whole configurations, with noise allowed for.